# Coding assistant versus fraud check: the same safeguards, different reach

Imagine one company selling two products built on Claude, both with Enterprise Frontier Safeguards (EFS) on Claude Platform. Its own customers, called end customers, use one or the other. The two products fall into different classifications.

| | Coding assistant | Fraud check |
|---|---|---|
| What the end customer does | Asks for anything in their own words | Makes a purchase |
| What comes back | The code Claude writes | "approved" or "declined" |
| What is limited | Neither instructions nor output | Both instructions and output |
| Classification | Promptable | Non-promptable |
| Who it can serve with EFS | Only end customers eligible for EFS | All of its end customers |

Users of the coding assistant have something close to general API access and choose what Claude is used for, so each one must be eligible for EFS when first served with it. The company can still serve the others with standard data retention and human review.

For the fraud check, eligibility is required only of end customers who store their own safety data and review their own Safety Cases. This wider reach depends on guardrails that actually enforce the limits. It also describes EFS on Claude Platform specifically. On a cloud platform, including Claude Platform on AWS, begin with the requirements for each kind of offering.

An offering doesn't have to restrict both sides, as the fraud check does, to be non-promptable. One enforced limit is sufficient. A meeting recap restricts only the instructions, since the builder alone writes them and people receive a summary. A shopping assistant restricts only the output: shoppers phrase requests freely and see nothing except the builder's listings.